When Python code is finished with a Claude Managed Agents session, it can either archive the session or delete it, and each action has a call of its own. Archiving uses `client.beta.sessions.archive(session_id=...)`, while deletion uses `client.beta.sessions.delete(session_id=...)`. The helper below picks one of the two for a given session ID.

```python
def finish(client, session_id, archive):
    if archive:
        client.beta.sessions.archive(session_id=session_id)
    else:
        client.beta.sessions.delete(session_id=session_id)
```